Money spent reaching people 90 minutes outside a business's service radius is pure waste and the single most common fixable leak in local ad accounts, so tightening geography to the serviced area heads the list of useful targeting edits. Two others join it: keeping existing customers out of acquisition campaigns, and broadening an audience once frequency (repeat views per person) passes 4, because a wider audience does better than a new creative shown to a burnt one. That assessment and list come from the Change Playbook in the ad-manager skill of Anthropic's small-business plugin.